Thin margins and steadily rising customer expectations press on retailers at the same time, and the push to automate collides with the need to keep service quality intact. Anthropic groups these pressures together as a squeeze that is familiar to retailers. The description appears in its claude.com article on AI in retail, which introduces the Enterprise AI Transformation Guide for Retail.